**Checklist for a per-message effort request**

Per-message effort (Claude API beta, select models) needs two additions to a request and one field left alone:

- Message: an entry in `messages` with `role: "system"`, empty `content`, and the new level in `output_config.effort`.
- Header: the `mid-conversation-output-config-2026-07-01` beta header.
- Top-level value: the request's own `output_config.effort`, which keeps the level it already had.

The added message looks like this when the new level is `low`:

```json
{"role": "system", "content": [], "output_config": {"effort": "low"}}
```